Kwame's bookkeeping assistant contains a long `while` loop: send a request, look for a tool call, run the Python function, append the result, send again. The Anthropic Python SDK has a built-in replacement called the tool runner. `client.beta.messages.tool_runner()` automatically calls tools defined with `@beta_tool()`. It returns a `BetaToolRunner`, which is an iterator, and each iteration yields a new `BetaMessage` from an API call. With `sum` being a function decorated with `@beta_tool` that adds two integers, his loop shrinks to this:

```py
runner = client.beta.messages.tool_runner(
    max_tokens=1024,
    model="claude-sonnet-5-6",
    tools=[sum],
    messages=[{"role": "user", "content": "What is 9 + 10?"}],
)
for message in runner:
    rich.print(message)
```

Because every API response passes through the `for` loop, Kwame can still print or log each message along the way while the runner executes the tools.